"Launch a pilot" is the second of three steps in Anthropic's approach to AI adoption in life sciences. Teams run carefully chosen pilots that show value quickly while building real expertise. In Anthropic's Enterprise AI Transformation Guide for Life Sciences, it follows "Lay the foundation" and precedes "Scale impact."